`setup-content-studio` is the skill in TechWolf's Content Studio plugin that sets up a new content studio for a person. According to the plugin's listing on the Claude plugin marketplace, it copies the plugin template and then adapts it to that person's voice, themes and content types. The adaptation happens through interactive discovery.